**Q: Where does sending and saving files through Claude's connectors actually work? Desktop only?**

It isn't limited to desktop. File transfers with connectors, the beta feature that lets Claude send files to connected apps and save files from them, work in chats in the new Claude experience on the web, in Claude Desktop, and in Claude for iOS and Android. They also work in Claude Code in your terminal, in VS Code, and on the web.

Three places are excluded: incognito chats, scheduled tasks, and Claude Code sessions started with Remote Control. Your plan matters too, since the beta is rolling out gradually on Pro, Max, and Ultra and is off on Team and Enterprise until an owner enables it.